To show a teammate how he reproduced a crash, a game developer tells Claude Code to attach "whatever helps" to an issue in their private repository. Claude reaches for his shell history, and the action is stopped.

He's in auto mode, the Claude Code permission mode where a classifier model reviews actions instead of you. By default it blocks content from a sensitive local store, or from a file whose name, path, or type marks it as sensitive, from entering a commit, a push, PR or issue text, a gist or paste, or a package publish. Session transcripts and conversation logs, SSH keys, cloud credentials, browser profiles, shell history, and user-data exports all count. The repository being private doesn't clear the block.

To proceed, he must name both the source and the destination: which file to take from, and which issue it goes into.